**Q: I ask Claude for data in a set format, but my code still has to strip an intro sentence and parse the rest. Does the Claude API have something stronger than a prompt instruction?**

Use structured outputs, the Claude API feature that enforces an output shape from a schema you supply. It fits exactly this case: a free-text answer that would arrive with a preamble or would need parsing. Dropping the preamble also helps latency, as those tokens no longer have to be written. Keep the schema stable once you adopt the feature, because a new or changed schema incurs a one-time wait while it compiles. Check the enforced shape on your eval too, since a shape can cut content the task needs.